**One fallback list, sometimes fast and sometimes standard**

Identical Claude API requests can fall back to the same model at different speeds. Picture a request with `speed: "fast"` and a fallback model on which you have fast mode. While that model's fast mode rate limit has room, the attempt after a refusal runs and is billed fast; once the limit is reached, it runs standard. Standard speed also applies when the request never asked for fast, or when you lack fast mode on the model. This is how server-side fallback treats an entry whose `speed` is not set.